**On-call runbook: which object to open for a federation alert**

Our services reach the Claude API through Workload Identity Federation (WIF). Two configured objects govern it. The *issuer* describes the identity provider that signs our JWTs, and the *federation rule* (`fdrl_...`) sets which JWTs are accepted and which OAuth scope the minted token gets.

**Open the issuer for a `401 authentication_error` caused by `iss` or keys.**

Extract `iss` from the rejected JWT:

```bash
jq -rR 'split(".")[1] | gsub("-";"+") | gsub("_";"/") | @base64d | fromjson | .iss' <<< "$JWT"
```

Compare it with `issuer_url` byte for byte. A different scheme or a stray trailing slash is enough for a denial.

If they agree, look at the JSON Web Key Set (JWKS). The exchange fails when the fetch fails, the set is stale, or the JWT's signing key isn't in it. An `inline` issuer needs updating with the rotated keys. For `discovery` and `explicit_url` issuers, confirm that the JWKS endpoint can be reached on port 443.

**Open the rule for ID problems.**

A `400 invalid_request_error` can mean a malformed `federation_rule_id` or a missing required field, and its message says what is wrong. A rule that doesn't exist, is archived, or doesn't authorize the JWT yields one shared `401`, which prevents enumeration. When the Claude Console's authentication history has no entry for a `401`, Anthropic usually didn't recognize the ID. Confirm it in the Console and check that the rule isn't archived.

**Open the rule's `oauth_scope` for a `403`.**

A `403` from a Claude API endpoint after a successful exchange means the token's scope doesn't grant that endpoint. Compare `oauth_scope` with the scopes the endpoint needs.